**I've set `inference.provider: vertex` on our self-hosted Claude Managed Agents server. How does it log in to Google Cloud, and what must be switched on?**

With `vertex`, which sends model calls to Claude Models on Google Cloud (Google managed), the server uses Google Application Default Credentials. These come from the file that `GOOGLE_APPLICATION_CREDENTIALS` names, or from the service account that Compute Engine, Cloud Run, or GKE attaches.

Then confirm three things:

* The identity has the `roles/aiplatform.user` role on the project.
* The project has the `aiplatform.googleapis.com` API enabled.
* The project has the Claude models that you use enabled.

On Docker Compose, pass both the variable and the file to the server. The Kubernetes chart passes no Google Cloud variables, so use workload identity there.